**Headers of Create Enrollment URL**

Create Enrollment URL (`POST /v1/user_profiles/{user_profile_id}/enrollment_url`, part of the beta User Profiles API) lists three headers, and each one is optional:

- `anthropic-version`, a string
- `anthropic-beta`, an array of `AnthropicBeta` values
- `anthropic-workspace-id`, a string

The endpoint creates a link that takes a user profile's end customer to the Verification Portal from Claude Platform on AWS. For the Claude API, the link to create is an action URL.